A business's profile, reviews and updates give their names to three tools in a search engine optimization (SEO) plugin for Claude:

- `get_business_profile`
- `get_business_reviews`
- `get_business_updates`

Competitors and domains give their names to three others:

- `find_serp_competitors`
- `get_domain_overview`
- `get_domain_keyword_suggestions`

The plugin that lists all six is OpenSEO, found in the Claude marketplace on claude.com.